**How do I turn on Claude's between-tool-call notes in the Messages API?**

Those notes are called progress updates, and showing them takes three steps. First, set `thinking.display` to `"updates"`. Second, send the `thinking-display-updates-2026-08-18` beta, because the setting is in beta. Third, show every thinking block in the response that has text.

With the Python SDK and a supported model such as `claude-opus-5-5`, pass these arguments to `client.beta.messages.create`:

```python
thinking={"type": "adaptive", "display": "updates"},
betas=["thinking-display-updates-2026-08-18"],
```

The third step happens in your app. Under this setting the reasoning blocks stay empty, so checking each thinking block for text picks out the updates.